A school administrator asks Claude for a brand-new Word handbook, with no existing file to start from. The docx skill, featured in Anthropic's guide "How to create Skills," directs Claude to docx-js, which creates Word documents using JavaScript/TypeScript. The workflow has three steps. First, and marked mandatory, Claude reads the skill's `docx-js.md` file (~500 lines) from start to finish; the skill says "NEVER set any range limits when reading this file." That file supplies detailed syntax, critical formatting rules and best practices. Second, Claude writes a JavaScript/TypeScript file using the Document, Paragraph and TextRun components, and may assume dependencies are installed. Third, it exports the result as .docx with `Packer.toBuffer()`. Editing an existing document follows a different route, through a Python library.